**Conditions for using `bill_to: "self"` after a refusal**

`bill_to: "self"` in `billing_policy` resends a refused linked billing request (Claude Platform OAuth, beta) as one that you pay for. It must be sent as your operator service account, and a customer's access token isn't the credential for it. An organization that Anthropic has limited to billing customers can't pay for requests itself, so it lacks this option. The refused attempt billed no one if the Claude API refused it before Claude began replying. Repeating an unchanged request after a `402` or `403` is pointless while the cause persists, except in a new connection's first seconds.